**Q: A coworker says an MCP client's OAuth client ID can just be a URL. I'm new to this. Is that a real thing, and what is it called?**

Yes, the mechanism is called OAuth Client ID Metadata Documents. SEP-991, a Model Context Protocol (MCP) proposal created 2025-07-07, proposed adopting it as specified in draft-parecki-oauth-client-id-metadata-document-03. The OAuth client uses an HTTPS URL as its client identifier, and that URL points to a JSON document holding the client's metadata. SEP-991 proposed this as an additional way to register clients in MCP, alongside the approaches that already existed. Because the SEP is Final and kept as a historical record, check the current MCP specification for the binding rules before you build on it.